"Showing some of how many?" is the line Adaeze wants under the file list in her migration planner, where an agent searches a huge monorepo by file pattern and the list gets cut short.

She can read the number from the `Glob` tool's result in the TypeScript Agent SDK. In `GlobOutput`, `totalMatches` reports how many files matched before truncation. It has a companion, `countIsComplete`: when that is false, the underlying search truncated its own output, so `totalMatches` is only a lower bound. Both fields are optional and require Claude Code v2.1.191 or later, the version bundled with SDK v0.3.191.

```typescript
function describeTotal(output: {
  totalMatches?: number;
  countIsComplete?: boolean;
}) {
  if (output.totalMatches === undefined) return "total unknown";
  return output.countIsComplete === false
    ? `at least ${output.totalMatches} files`
    : `${output.totalMatches} files`;
}
```